Auditing or exporting what happened in a Claude Enterprise organization starts with getting the records. A team might need the chats that members held, the files and projects involved, the transcripts of sessions, the activity that occurred, or the users themselves. Anthropic makes all six categories retrievable through calls that the organization sends to Anthropic once events have taken place. The feature that provides this audit and export access is the Compliance API.